**Using a `.netrc` entry or CLI token behind the Agent Proxy**

Sign-ins that programs can read inside a Claude Code session, a command-line tool's token or a `.netrc` entry for instance, can be sent to an allowed HTTPS host. Provided no saved credential is added for the host, and the host isn't one of the Anthropic or GitHub hosts where the header is removed, the self-hosted Agent Proxy lets the sign-in through. It goes to the request's own host and nowhere else, carried in the session's `Authorization` header.